**AI capabilities change so often. How should I structure my agent code so I'm not rebuilding it constantly?**

Design for modularity. Anthropic's guide "Building effective AI agents" notes that new capabilities and features emerge regularly, and it recommends modular design so you can evolve an agent's capabilities without radically redesigning your infrastructure. As an example, it describes a composition pattern with three parts. Prompts are defined in centralized configuration files or libraries. Tools are discrete, reusable modules. Agents are defined as needed, and each one uses only the tools or resources required for its assigned task. In the guide's words, "Your architecture should bend with progress, not break under it."